**Q: I'm new to using AI for cite-checking and one thing worries me. Say Claude can't pull up the text of a case I cited. How does the claude-for-legal brief skill want that reported?**

As "could not check." The brief-section-drafter skill in Anthropic's claude-for-legal repository tells Claude to use those words when a citation's source text is unavailable, and never to say "confirmed" in that situation. The skill's reasoning concerns false positives, meaning a report that "this cite is fine" when the underlying text couldn't be read. It ranks that outcome as worse than the admission "couldn't check this one." Citations that could not be retrieved are also counted in the final coverage report, marked for manual verification.